The Financial Advisors plugin on the Claude marketplace draws on data from three kinds of systems that an advisor uses: the custodian, the CRM (customer relationship management system), and planning platforms. According to its listing, it uses that data for five kinds of work: preparing for client meetings, drafting follow-ups, reviewing portfolios for rebalancing, building estate and tax briefs, and running compliance checks.